**Q: Found `~/.ccd/t/` on one of our Linux servers, and it's still full after a reboot. What creates it?**

Claude Code does, during Claude Desktop SSH remote sessions. The folder holds Claude Code's temporary files, such as pasted images and background task output.

It's used under one condition: the host runs Linux or macOS, and Claude Code can't use its own folder in the host's temporary directory. In that case, the temporary files go to `~/.ccd/t/` in the SSH user's home directory. What you saw after the reboot is expected, because a restart of the host doesn't clear this folder.